To send a service-account credential when Claude Desktop fetched its bootstrap configuration, administrators of third-party (3P) deployments got a supported alternative to `user:password@` in `bootstrapUrl` on 2026-08-18, in v1.32885.1. A fixed credential went in static headers attached to each fetch, through `bootstrapHeaders`. A rotating token came from an executable that printed JSON headers, named by absolute path in `bootstrapHeadersHelper`, with helper output layered over the static set. Only device management or a local configuration file could supply either key, and header values appeared masked in diagnostics.